# Troubleshooting: the Claude sidebar is open but can't work on the file

**Applies to:** Claude for Google Workspace, the beta extension (Pro, Max, Ultra, Team, and Enterprise plans) that edits Google Docs, Sheets, and Slides files from a sidebar. Match the symptom below once the sidebar has loaded.

### Sending a message produces nothing
*Possible cause:* Firefox, or a browser with strict tracking protection, is keeping the sidebar from communicating with the document. Firefox is not supported in this beta.
*Fix:* Move to Chrome, Edge, or Safari. If one of those is already in use, reload the file and open Claude again.

### Every action fails, or Claude can't read or change the file
*Usual cause:* The browser is signed in to more than one Google account.
*Fix:* Open the file in a window that has just one Google account signed in. A separate Chrome profile works for this. Then launch Claude again from the Extensions menu.

### "This document's Claude add-in script is out of date"
*Cause:* Google is still delivering an older version of the extension to this file.
*Fix:* Reload the file and reopen Claude. When the message lasts more than a few minutes, try again later.

### Claude says it can't read a tab in Google Sheets
*Cause:* The tab is a Connected Sheet, which shows live data backed by BigQuery. Claude cannot read or edit such tabs.
*Fix:* Choose Data, Data connectors, Extract to copy the rows into a regular tab, and repeat the request.